**`role_arn` in an `aws_role` execution identity (Claude Managed Agents)**

`role_arn` identifies the AWS IAM role that an agent's runs execute as. It belongs to an `execution_identity` object of type `aws_role` in the Create Agent endpoint of Claude Managed Agents, `POST /v1/agents`, which is in beta and requires `managed-agents-2026-04-01` in the `anthropic-beta` header. The value can be up to 2048 characters long and has to match `^arn:aws(-[a-z]+)*:iam::[0-9]{12}:role/[\w+=,.@/-]+$`. That pattern demands exactly 12 digits for the AWS account ID.

```json
{
  "execution_identity": {
    "type": "aws_role",
    "role_arn": "arn:aws:iam::123456789012:role/my-agent-runner"
  }
}
```